Three engineers have an hour to finish a launch review. Their habit is to pass a file around with names like "final-v3", taking turns so nobody overwrites anyone else.

If the presentation is a Claude Slides deck, meaning one built in a conversation with Claude, turn-taking is unnecessary. Teammates with edit access can work in the deck at the same time as the person who made it. The engineer who created it opens Share and gives the other two edit access; view or comment access isn't the level needed for this, and people she invites need a Claude account. While they work, the slide thumbnails show who is on each slide. One engineer sees a colleague on the timeline slide and moves to the risks slide instead.